**Can I use one terminal for everything?**

*I'm the kind of person who lives in a single shell. I exported the variables for our self-hosted Claude Managed Agents server, and I was about to start Claude Code and run `docker compose` right there. Any harm?*

Open another terminal for those two. `ANTHROPIC_BASE_URL` and `ANTHROPIC_API_KEY` are how the official SDK and the `ant` CLI find your server and authenticate to it, but Claude Code and `docker compose` read the very same variables.

Dedicate one terminal to the self-hosted server and set both variables in it. Use it for your SDK scripts and for commands such as `ant beta:agents list`, and keep Claude Code and `docker compose` out of it.